A platform engineer at a media company worried that Claude would rank her team's outages on some generic scale instead of the names her rotation had used for years.

The investigation checklists of the `incident-investigate` skill, part of Anthropic's claude-tag-oncall plugin, address this directly. They start from the observation that "Every org names and cuts its severity levels differently." Claude is therefore told to use the levels recorded in the team's section of the oncall memory, the shared workspace notes written during `oncall-init` setup, and to use them in the team's own words. Those levels take precedence over the checklist's general severity guidance. That guidance has two uses only: reasoning towards a guess when the oncall memory says nothing on the matter, and building an argument when Claude needs to make the case for a level.